**Safety Case and Transcript storage by platform**

**Safety Case and Transcript storage** is handled differently on the two platforms when a workspace uses an Amazon S3 bucket for Enterprise Frontier Safeguards (beta). On Claude Platform on AWS, select your bucket under it on the workspace's **Data retention** page, in addition to **Sealed Safety Data storage**. On Claude Platform, the setting is optional, and you can select your bucket only if it can receive Transcripts and Safety Cases. Leaving it without a bucket there means that your team gets Safety Cases only if your organization has access to the Safety Cases API.